A backend engineer maintains an assistant whose instructions have grown with every new feature request. Each time she adds behavior, she has to guess where it should live: as a function the agent calls, as a packaged set of instructions, or as a separate helper agent that takes over part of the job. She wants to hear that choice discussed directly.

Code w/ Claude 2026 has a session on exactly this, titled "Tool, skill, or subagent? Decomposing an agent that outgrew its prompt". Its description opens with the question she keeps facing: "When does logic belong in a tool, a skill, or a subagent?" The title names the starting problem, an agent that has grown too large for a single prompt, and the session treats the three placements as a decision framework to learn.